SEP-986, the Model Context Protocol (MCP) proposal "Specify Format for Tool Names" created on 2025-07-16, lists its security implications as none. It states that standardizing the tool name format, which covers allowed characters and length, does not introduce new security risks. The statement concerns the naming format that the proposal defines. SEP-986 is preserved as a record of the accepted design, while the current MCP specification holds the authoritative requirements.